In a Python tip-splitting app, a raw schema carried Pydantic's `gt` and `decimal_places` on the amount field, and the Claude API took it without complaint. After the developer rewrote the field as an `anyOf` of number and null, leaving those keywords beside it, requests began failing with a 400 error.

Placement explains both outcomes. Structured outputs, which shape Claude's replies to a JSON schema, reject a particular group of keywords only on an object or next to `anyOf` or `$ref`. The group is `example` plus Pydantic's `ge`, `gt`, `le`, `lt`, `multiple_of`, `max_digits` and `decimal_places`. In any other position the API accepts them and does not enforce them. So the earlier schema never guaranteed a positive, two-decimal amount. The developer removes the keywords from beside `anyOf` and validates the amount in Python. Some rules and limits differ on Claude 5.5 and earlier models.